Which caps apply to Claude's work in Slack depends on where the work happens. Both channels and group DMs bill to the organization's usage balance and fall under the organization's monthly Claude Tag spend limit. On top of that, a channel can have its own cap, called a per-channel limit. For group DMs, the additional cap is applied to each group DM and is named the **Default spend limit**.